A biotech analyst spends most mornings switching among a literature database, a trial registry, a patent search site and a regulator's approvals page, and she wants one place where Claude can reach all of them. The Amass Connector, listed in the Claude marketplace, is aimed at that problem. It is a life sciences intelligence connector that brings publications, clinical trials, drugs, genes, regulatory approvals and patents into a single cross-linked connector, meaning that records of one kind point to related records of another. Amass describes the product as "the biomedical intelligence layer for AI." To start, the analyst opens the Amass Connector page in the Claude marketplace and selects Add to Claude.